**Q: I set `cleanupPeriodDays`, so old sessions should disappear from my external session store too, shouldn't they? Using the Claude Agent SDK for TypeScript.**

They won't. `cleanupPeriodDays` is a CLI setting that sweeps the local-disk transcripts under `CLAUDE_CONFIG_DIR`, and it runs independently of your `SessionStore`, the external backend you pass in `options.sessionStore`.

The SDK never deletes from that store on its own. Deletion happens only when you call `deleteSession()` and your store implements `delete()`, and both conditions have to hold. Retention in the store is therefore your job. Add a TTL, a lifecycle policy or a scheduled cleanup that matches whatever compliance requirements apply to you.